`environmentID:`, `asyncTools:` and `title:` accompany `agent:` in the minimal PHP call (SDK 1.0.0+) that starts a Claude Managed Agents session. `environmentID:` ends in a capital `ID` and takes the ID of an existing environment. `asyncTools:` is given the array `['type' => 'enabled']`, and `title:` is a plain string.

```php
$session = $client->beta->sessions->create(
    agent: ['type' => 'agent', 'id' => $agent->id, 'version' => $agent->version],
    environmentID: $environment->id,
    asyncTools: ['type' => 'enabled'],
    title: 'Quickstart session',
);
echo "Session ID: {$session->id}\n";
```